A plumbing company's owner manages his own Google ads in the evenings. He wants to know what a click on a new keyword costs today, how many people search for it, and why his ads keep appearing for searches that have nothing to do with plumbing.

According to its Claude marketplace listing, the Adspirer Search Ads plugin handles these jobs from Claude. It can research Google keywords with live CPC (cost per click) and search volume. It can review search terms and add negative keywords, which are terms that an advertiser excludes. Adspirer's description also says that the plugin can find wasted spend and check impression share and Quality Score. The live CPC and volume research is described for Google keywords, although the plugin as a whole runs both Google Ads and Microsoft Advertising campaigns.